**Adding client-side validation to a form that creates agents in Claude Managed Agents. What maximums do I enforce for the prompt, the description and the tags?**

Those inputs map to three fields of the CreateAgent body. The prompt is `system`, an optional top-level string of up to 100,000 characters. The `description` is also optional and much shorter, at up to 2048 characters. Your tags go in `metadata`, which has three separate limits: at most 16 key-value pairs, keys of 64 characters or fewer, and values of 512 characters or fewer.

Don't mark `system` or `description` as mandatory on the API's account, because only `name` (1-256 characters) and `model` are required. The endpoint is in beta and needs the header `anthropic-beta: managed-agents-2026-04-01`.